**Sending PDFs and text documents to Claude from Go**

The Anthropic Go SDK represents a document as one content block inside a user message. A single generic helper, `anthropic.NewDocumentBlock`, builds that block for every kind of document source. The helper fills in `MediaType` and `Type` by itself, so the caller supplies only the document's data or its location.

A PDF held in memory travels as base64 text. Encode the bytes with Go's standard `encoding/base64` package, wrap the string in `anthropic.Base64PDFSourceParam`, and place a text block with the instruction in the same message:

```go
b64 := base64.StdEncoding.EncodeToString(pdfBytes)

msg := anthropic.NewUserMessage(
    anthropic.NewDocumentBlock(anthropic.Base64PDFSourceParam{Data: b64}),
    anthropic.NewTextBlock("Summarize this document"),
)
```

Two more source structs fit the same helper. When the PDF is reachable at a web address, `URLPDFSourceParam` carries that address in its `URL` field. When the content is plain text, `PlainTextSourceParam` carries it in `Data`:

```go
anthropic.NewDocumentBlock(anthropic.URLPDFSourceParam{URL: "https://..."})
anthropic.NewDocumentBlock(anthropic.PlainTextSourceParam{Data: "..."})
```

Both `Base64PDFSourceParam` and `PlainTextSourceParam` have a field called `Data`, but the contents differ. The first holds the base64 encoding of a PDF file, and the second holds the text itself. In all three cases the surrounding code stays the same: the block goes into `anthropic.NewUserMessage`, and that message goes into the `Messages` slice of `anthropic.MessageNewParams` for a call to `client.Messages.New`.